**I came back to a Code Modernization project after a break and have no idea where I left off. Is there a command for that?**

Yes, run `modernize-status`. It belongs to the Code Modernization plugin in Anthropic's claude-plugins-official repository, a Claude Code plugin for understanding, planning and modernizing legacy codebases. The command takes one argument, `<system>`, which names the system being modernized, and it reports where that system's modernization stands in one screen. You get three things from it: your progress, anything that has gone stale, and the exact next command to run. Its own description opens with "Where am I?" and ends with "start here when unsure", so it is meant for the situation you are in.